A subtitle-localization agent carries this line in its system prompt, added to hold costs down: "reserve the advisor for genuine uncertainty". Its developer has now read that a mid-task reminder can help fast models, and is about to add one.

The agent runs the advisor tool, in beta on the Messages API under `advisor-tool-2026-03-01`: a lower-cost executor model consults a higher-intelligence advisor model. The reminder is the mid-conversation nudge, a user message telling the executor it hasn't consulted the advisor yet and should do so before committing to an approach.

Here the nudge should be skipped entirely. Restraint language in the system prompt asks for fewer calls while the nudge asks for a call now, and the two instructions conflict. Moving the nudge to a later turn is not the recommended fix for this case; with restraint wording in place, the code that appends the reminder is left out.